Coaching, safety monitoring and evaluation were assigned to separate models in Wondr Health's AI coach. Automated evaluations went to Claude Haiku, acting as an LLM (large language model) judge. Detecting escalation scenarios inside the safety subagent went to Claude Sonnet, and the reasoning of the coaching agent itself went to Claude Opus 4.5. Amazon Bedrock serves all three models in the system, which is named Wonda.